**My understanding is that Kapture can screenshot a single element rather than just the page, and that it surfaces console output too. Correct?**

Correct on both counts. Kapture Browser Automation, the Claude marketplace plugin that controls browsers through the Model Context Protocol (MCP) using Chrome DevTools, lists capturing screenshots of pages or of specific elements as a key feature. It also lists monitoring console logs in real time. A third inspection feature sits alongside those two: Kapture can extract content from the DOM, the browser's structured representation of a page, and query elements in it. Its tool list includes matching names, among them `screenshot`, `dom`, `elements`, `elementsFromPoint` and `console_logs`.